**Which thinking blocks can be dropped from a replay**

Thinking blocks returned by the Claude API form a chain, because every signature refers to the block before it. An application may replay fewer of them by trimming the start or the end of the sequence, but what remains has to be an unbroken run in its original order. When a strip is forced, apply a deterministic rule and record it, so later requests repeat it exactly. A gap or a shuffle fails the preserved thinking chain check with kind `predecessor_missing` or `predecessor_reordered`, as in the header `kind=predecessor_missing; pattern=not_applicable`.